A data engineer named Tomás wants a Python script in which Claude coordinates many helper agents over a folder of files, and he is unsure which options to pass.

Dynamic workflows in Claude Code fit: Claude writes an orchestration script and hands it to the Workflow tool, which spawns subagents. The Python Agent SDK has no interactive permission prompts, so tool calls follow the rules you configure, and `"Workflow"` belongs in the allowlist. The Claude Cookbook example published July 22, 2026 used these options:

```python
ClaudeAgentOptions(
    cwd=str(WORKSPACE),
    model=MODEL,
    allowed_tools=["Read", "Write", "Edit", "Glob", "Grep", "Workflow"],
    permission_mode="acceptEdits",
    max_turns=40,
    setting_sources=[],
)
```

`WORKSPACE` is the working folder and `MODEL` is the session model. Spawned subagents run in acceptEdits mode and inherit the allowlist. A read-only Bash call may still succeed outside it, because non-interactive runs auto-allow read-only commands and deny the rest.